The CloudFormation deploy command in the Claude Console's **Connect storage** dialog creates the AWS resources for Enterprise Frontier Safeguards (beta) customer-owned storage on Amazon S3. It arrives with your values filled in and should be run as shown. First save the file in an empty folder and, from there, confirm that you are working in the bucket's AWS account:

```bash
aws sts get-caller-identity
```

Run the deploy command in the same terminal. When it works, the output contains `Successfully created/updated stack` and your stack's name.